A team running a hotel booking assistant on the Claude API compared a dozen speed-ups on its eval last quarter. After seeing the numbers, the lead decided that the median mattered more than slow outliers, and that choice happened to favour her preferred model. Nobody trusted the outcome.

Claude Platform's latency guidance describes a measured search, a staged comparison of many changes on an eval, that guards against this. The decision rules and the plan go into the report file before the first comparison runs. Each stage's results are written down before anyone reads the next stage's. The order matters because it stops a rule from being picked after its result is known. Rules may still change midway, but a changed rule has its reason recorded beside it in the report.